The `earnings-preview-single` skill in the S&P Global plugin (Anthropic's anthropics/financial-services repository) opens its Phase 4 research with a Kensho Grounding `search` for earnings estimates. The query template, with the company's ticker filled in, is:

```
[TICKER] earnings estimates consensus EPS revenue upcoming quarter
```

From the results Claude records three things: consensus EPS (earnings per share), consensus revenue, and the direction in which estimates have been revised over the last 90 days.